Only Claude Enterprise organizations can manage Bundles (named sets of access for Claude in Slack) through an API, and that API is still a beta. It is the Claude Tag API, whose beta header is `experimental-claude-tag-2026-10-21`. A Python developer looking for the Bundle methods finds them on an `anthropic.Anthropic()` client under `client.beta.organization.claude_tag.bundles`, as in this read of one Bundle:

```python
client = anthropic.Anthropic()

bundle = client.beta.organization.claude_tag.bundles.retrieve(
    "capp_011CZkZjLP1cWxj5EtMmdgbq"
)
```